# Troubleshooting incognito chats in Claude

Incognito chats are temporary Claude conversations, enabled with a ghost icon, that are not saved to chat history or memory. These are common surprises and their causes.

**Symptom: there is no ghost icon.**
Check whether you are starting the chat within a project. Incognito mode currently works only for chats outside of projects, so the icon isn't shown there. Either start a new chat outside of the project, or stay in the project and turn off "Memory" in the "+" menu before sending your first message. With that setting off, Claude won't use or add to memory in the chat. The result is not identical to incognito: the chat remains in your chat history, and Claude can still find it when searching past chats from your other conversations.

**Symptom: Claude won't create a file or run code.**
If you have the new Claude experience, this is a known limit of incognito mode. Claude can't create files or run code in incognito chats.

**Symptom: you closed the chat by mistake and can't find it.**
The "x" in the upper right corner closes an incognito chat, and a closed one cannot be reopened, whether the click was deliberate or accidental. It won't be in your chat history either. The only protection is to save important information before ending the session.

**Symptom: the chat turned out to be useful and you want to keep it.**
An incognito chat can't be converted to a regular chat or saved to your history after it starts. Save the parts you need while it is still open.